**`error_max_turns`**

`error_max_turns` is the `subtype` of the result message that a Claude Agent SDK session yields when it reaches its turn limit (`maxTurns` in TypeScript) before the agent finishes. Check `subtype` to detect this ending. After yielding that result, a single-shot `query()` call raises an error that includes `Reached maximum number of turns`, so wrap the message loop in a try block.

```typescript
import { query } from "@anthropic-ai/claude-agent-sdk";

try {
  for await (const message of query({
    prompt: "Create a static website",
    options: { maxTurns: 15 },
  })) {
    console.log(message.type);
  }
} catch (error) {
  console.log(`Session ended with an error: ${error}`);
}
```